A biotech startup's founder is brainstorming reasons a volunteer might be unsuitable for her company's drug trial and worries that she is missing whole categories. Section 5.2 Exclusion Criteria of the NIH-FDA Phase 2/3 clinical trial protocol template, part of the clinical-trial-protocol skill in Anthropic's anthropics/healthcare repository, gives her a starting list to consider. It names pre-existing conditions or concurrent diagnoses, concomitant use of other medications or devices, and known allergies. It adds other factors that would cause harm or increased risk to the participant or to close contacts, and factors that would preclude the participant's full adherence with or completion of the study. These are suggestions to weigh and the list is not closed: the template says additional criteria should be included as appropriate for the study design and risk.